Escalation to the compromised MCP tunnel response follows whenever a Claude Enterprise leak check turns up an entry that no Owner recognizes and that no cluster or host uses. The Owner normally revokes it too. The revoke is skipped only where the exception for an unrecorded certificate authority (CA) forbids it, and the escalation happens regardless. An entry meeting that description is called an unknown certificate or token.